Amira heads sales at a five-person consultancy. Her work is scattered across mail, meetings, shared files, a customer database and contracts, and she has just gained access to an assistant that knows little about any of it. She isn't sure what to hook up first.

Claude Duet (research preview), the proactive agent she is setting up, can use the apps she has already connected in Claude. The recommended order starts with email and calendar. After those, she adds the apps where her work lives, such as Google Drive, HubSpot, QuickBooks or Docusign. Claude Duet can do more once it knows her work, so connecting the tools it doesn't have yet comes early. Amira manages access to these apps in her Claude settings.